**`--transport` and `--server-url` in the MCP Inspector**

`--transport <type>` sets the transport to `stdio`, `sse`, or `http`, and `--server-url <url>` gives the server URL for SSE or HTTP. The web, CLI, and TUI clients of the Model Context Protocol (MCP) Inspector each define both flags. They apply only to ad-hoc targets, that is, to one server named directly rather than loaded from a `--catalog` or `--config` file.

```bash
mcp-inspector --server-url https://api.example.com/mcp --transport http
```